**Q: Checking before I start: if the Claude Office add-in goes through our existing LLM gateway, there's nothing new to provision?**

That's right. In the direct cloud setup run by the `claude-for-msft-365-install` plugin, the `gateway` path lists its provisioning as none. The add-in calls your gateway, and the gateway passes requests on to whatever sits behind it. What you supply is configuration in the add-in's manifest: the key `gateway_url` holds the gateway's address. One more key is conditional. If your gateway does not use `/v1/messages`, you also set `gateway_api_format`; a gateway that does use `/v1/messages` doesn't need that key.